**Our runbook says `unauthorized_client` is always a config slip: fix it and resend. Any case where that's wrong?**

There is one. For a Linked billing token refresh (Claude Platform OAuth, beta), the runbook is usually right. `unauthorized_client` revokes nothing, and the `error_description` field usually names the cause, such as a missing default workspace or `offline_access` no longer being on your app. Correct that and send the refresh token again.

The exception is a changed or archived operator service account, the service account set on your app's **Client authentication** tab. After such a change, every refresh of a working token gets `unauthorized_client`, and sending again can't help. Add a step to the runbook that checks for a service account change before anyone retries.